One configuration in a Claude model × effort search may appear expensive when the real cause is a cache that broke during the move to it. Nothing flags the break, and the higher cost is easily blamed on the model. Both kinds of step carry this risk: the cache is per-model, and on the Messages API the top-level effort shapes the rendered prompt. The safeguard is a cache health re-verification following each step of the search.